The `functionize` skill is part of the Functionize MCP plugin in the Claude marketplace on claude.com. Its purpose is to operate and reference the Functionize Agentic Studio test platform and that platform's conversational agent session. The skill's description says to activate it whenever the user mentions Functionize or the Functionize agent session.